**Q: Writing a switch statement over the Bedrock delta type for Managed Agents. How many cases do I need?**

Two. In the beta Claude Managed Agents API for Amazon Bedrock, the type `BetaManagedAgentsBedrockDeltaType` is a string that takes one of two values:

```
BetaManagedAgentsBedrockDeltaType = "agent.message" or "agent.thinking"
```

One case handles `"agent.message"` and the other handles `"agent.thinking"`. Both values are lowercase, begin with the prefix `agent`, and use a dot rather than an underscore as the separator, so match the strings exactly as written. The type lists no third value.